On the Compliance API's local session list for Claude Enterprise, `updated_at.gte` matches sessions whose last inference call (a Claude API call the client makes during the session) happened at or after the given time. The `created_at` filters look at first activity instead. Use `updated_at.gte` to poll `GET /v1/compliance/apps/sessions/local` for sessions active since an earlier pass. Adding it alongside `created_at` bounds is allowed and leaves both the sort order and the pagination as they were.